**Is the folder where `ant` keeps its profiles configurable? I'd like it somewhere other than my home directory.**

Yes. Set `ANTHROPIC_CONFIG_DIR`, and Anthropic's `ant` CLI stores profiles, the logins saved by `ant auth login`, under that directory. Each profile has two files: `configs/<profile>.json` holds its settings and `credentials/<profile>.json` holds its tokens.

The defaults depend on the system:

| System | Folder |
|---|---|
| Windows | `%APPDATA%\Anthropic` |
| Linux and macOS | `~/.config/anthropic/` |
| Linux and macOS with `XDG_CONFIG_HOME` set | `$XDG_CONFIG_HOME/anthropic` |

`ant auth status` lists the folder in use as `Config dir`. In the `XDG_CONFIG_HOME` case, the Python, Java, Ruby and PHP SDKs still read `~/.config/anthropic/`, so set `ANTHROPIC_CONFIG_DIR` to that `Config dir` value to keep them in step.